A freelance video editor attaches three pictures to a generation job: a presenter, a coffee grinder seen from the side, and the same grinder from above. He isn't sure how to tell the model which picture is which.

Order decides it. According to the QuickDesign skill in the anthropics/claude-plugins-community repository, both nano-banana-2 (image edit) and Seedance 2.0 R2V (reference-to-video) reason over reference images in submission order. The first `--reference-image` flag becomes `@Image1`, the second `@Image2`, the third `@Image3`, and so on. The prompt then refers to the photos by those labels, not by describing what they show.

If he passes the presenter first, the side view second and the top view third, the presenter is `@Image1` and the grinder is `@Image2` and `@Image3`. A prompt line such as `@Image1 holds @Image2 / @Image3 in her right hand.` then points at the right files.